**Fixing `Message too large for cross-session delivery`**

This Claude Code error means a message from Claude to another of your sessions on this machine exceeded the limit of 1,048,576 serialized characters and wasn't delivered. Since resending unchanged text fails again, the content has to be reshaped. You have three options:

* Ask Claude to summarize the message.
* Ask Claude to put the bulk content in a file and send the file's path.
* Ask Claude to split the content across several shorter messages.